Some jobs call for more than one agent. In the Claude Managed Agents beta, an agent can pass tasks to others, using subagents or dynamic workflows, and can optionally consult an advisor model. All of this is configured in the agent's `multiagent` field. Watch one default: dynamic workflows are enabled, and stay so until you turn them off, when the type is `multiagent_20261001`.